Between creating a Claude message batch and reading its output, a C# program has to hold off until processing is over. It does so by sleeping for a minute, asking the Message Batches API for the batch again, and repeating until the status reads `"ended"`. In the Anthropic C# SDK this takes the form of a `while` loop around `Task.Delay` and `client.Messages.Batches.Retrieve`.

```csharp
while (batch.ProcessingStatus != "ended")
{
    await Task.Delay(TimeSpan.FromSeconds(60));
    batch = await client.Messages.Batches.Retrieve(batch.ID);
}
// results are read from here on
```